**Someone on my team insists that regional endpoints for Google-managed Claude need provisioned throughput and won't accept pay-as-you-go requests. True?**

That's incorrect. Claude Models on Google Cloud (Google managed) accepts pay-as-you-go traffic on every endpoint type: global (`"global"`), multi-region (`"us"` or `"eu"`) and regional (such as `"us-east5"`).

Provisioned throughput is the part you have to look up, model by model. Start at Google Cloud's "Anthropic's Claude on Google Cloud models" page (https://docs.cloud.google.com/gemini/platform/models/partner-models/claude), open the page for your model, and see which endpoint types offer it. The restriction that does apply to regional endpoints concerns models: they serve only Claude Sonnet 4.6 and earlier.